If production traffic goes through Claude Platform on AWS, grading code written with a different provider's client is incorrect for that app's eval. All code in the eval runner (the script that executes and scores test cases) takes its client class and model-ID format from the provider the app uses. That holds equally for apps on Amazon Bedrock, Vertex AI, Foundry or the first-party Anthropic API, and it covers the requests sent to a grading model, known as judge calls.